**Code review: is `prompt_size = usage.input_tokens` still correct?**

*A colleague's logging line predates our move to prompt caching on the Claude API. It has always worked, so I'm inclined to approve it.*

Ask for a change. With prompt caching in use, `input_tokens` leaves out every token that was read from the cache or written to it. It covers only what comes after the last cache breakpoint, so the logged number can understate the prompt. The full size is the sum of three usage fields:

```text
total_input_tokens = cache_read_input_tokens + cache_creation_input_tokens + input_tokens
```

`cache_read_input_tokens` holds tokens retrieved from the cache, and `cache_creation_input_tokens` holds tokens written when a new entry is created.